The owner of a small furniture workshop has judged how probable and how damaging three problems are, and now wants to turn each pair of judgments into a single rating. The risk matrix in the risk-assessment skill of Anthropic's Operations plugin gives the exact mapping from likelihood and impact to a risk level.

A high-likelihood risk is Medium at low impact, High at medium impact and Critical at high impact. A medium-likelihood risk is Low at low impact, Medium at medium impact and High at high impact. A low-likelihood risk is Low at low impact, Low at medium impact and Medium at high impact.

His late timber deliveries, high likelihood and low impact, are rated Medium. A broken saw, medium likelihood and high impact, is rated High. A lost wholesale client, low likelihood and medium impact, is rated Low.